**I want to validate thread IDs before calling the Bedrock Managed Agents API. What format do they have?**

Session thread IDs in the beta Managed Agents API on Amazon Bedrock begin with `sthr_` and match this regular expression:

```
^sthr_(local_)?01[1-9A-HJ-NP-Za-km-z]{22}$
```

After the prefix comes an optional `local_` segment, then `01`, then 22 characters from the listed class, which omits `0`, `I`, `O` and lowercase `l`. The same pattern covers both the thread's own `id` and its `parent_thread_id`. Remember that `parent_thread_id` is null for the primary thread, so a validator for that field must also accept null. Session IDs look different, for example `sesn_011CZkZAtmR3yMPDzynEDxu7`.